**My university gives us a different chatbot, not Claude. Since AI Fluency for educators is an Anthropic course, I assume I can't do the exercises?**

You can do them. The examples in "AI Fluency for educators" on Claude Academy use Claude.ai, but any chatbot will work, including the one your university provides. The course makes two recommendations for learners. One is access to an AI chat tool for hands-on practice, which you already have. The other is active teaching or curriculum development responsibilities. Expect the demonstrations to show Claude.ai while you carry out the practice in your own tool.